Which sites can Claude see once it is connected to a user's Savri web analytics? Savri's marketplace listing answers that access stops at the sites already open to that user in Savri. Permission is also split in two: at consent time, read and write scopes are each granted on their own. Savri describes both limits as properties of the Savri Claude Connector.